**Auditing who holds roles on a Claude encryption key**

When reviewing the IAM policy of a Google Cloud KMS key prepared for Claude's customer-managed encryption keys (CMEK), look for one Anthropic member bound to both `roles/cloudkms.cryptoKeyEncrypterDecrypter` and `roles/cloudkms.viewer`. If that member's address was taken from a chat message or an email, it should not have been used. The only correct address is:

```text
anthropic-cmek-client-us@gcp-anthropic-cmek-clients.iam.gserviceaccount.com
```